An escape-room company's hint bot picks its model in application code: every time a group starts a game, the backend names the Claude model to use for that conversation. The developer has just upgraded the stored agent and wonders whether that line of code matters.

In Claude Managed Agents (beta), the line is a session override, a model supplied when the session is created. It has to be migrated along with the agent, so the developer sets the new model and its settings in the override too. If the override still names the old model after retirement, the request returns a 400 error.

The mechanism also works in the helpful direction. An override with a supported model replaces the agent's retired model for that session. The replacement covers only that one session, so creating a session with the retired agent version and no override still returns a 400 error.